**Q: I want my own video layout around a real Zoom meeting in a web app. Custom video means the Video SDK skill in the Zoom plugin, doesn't it?**

Not for a real Zoom meeting. The `zoom-general` skill, in the partner-built Zoom plugin of Anthropic's knowledge-work-plugins repository, names this use case Custom Meeting UI (Web). It builds the custom video UI with Meeting SDK Component View and routes to `zoom-meeting-sdk-web-component-view` plus `zoom-oauth`. The skill's routing guardrails say to use `zoom-video-sdk` only when you are building a custom session product rather than a Zoom meeting. The linked file is `use-cases/custom-meeting-ui-web.md`.